**Q: We need both our Claude Code managed settings and the Claude Desktop on 3P restrictions in Code sessions. How?**

Merge them by setting `parentSettingsBehavior` in the Claude Code managed settings that you deploy, such as `managed-settings.json`:

```json
{
  "parentSettingsBehavior": "merge"
}
```

Claude Desktop's policy values are then layered under your Claude Code policy. This requires Claude Code v2.1.133 or later, which Claude Desktop on third-party (3P) includes.

Server-managed settings, a Claude apps gateway, and a `policyHelper` work differently, and `policyHelper` output is never merged. If `managedMcpServers` lists a server or `allowedPluginMcpServers` is set, `"merge"` stops user-added MCP servers from loading. If you rely on `blockReadsOutsideWorkingDirectories`, leave `sandbox.filesystem.allowManagedReadPathsOnly` and `allowManagedPermissionRulesOnly` out of your Claude Code policy, because both weaken it under `"merge"`.